Suppose a Claude Sonnet 5.5 or Claude Opus 5.5 conversation pauses rarely: just 1 or 2 gaps in 20 run between 5 minutes and an hour, each about half an hour at most. Here the 1-hour prompt cache is the dearer choice. Refreshing the shorter cache with extra calls cost 8% to 16% less on Claude Sonnet 5.5 and 8% to 13% less on Claude Opus 5.5 in Anthropic's default-effort runs. The setup to use is the 5-minute cache kept warm by keep-alive requests.